Watching network logs, Giorgos wonders whether an agent's blocked request still produces a name lookup or a half-opened connection to the forbidden site. When the agent's traffic goes through srt-proxy, the standalone HTTP proxy of Anthropic's Sandbox Runtime, it does not. The proxy first describes each request to the decider, a separate process that returns a verdict, and it resolves and connects to the upstream server only after that verdict is an allow. Until then nothing is dialled. A request that is denied, refused, timed out or malformed leaves the machine with no DNS query and no connection. Giorgos should therefore find no lookup or connection from the proxy in his logs for the blocked request.